**Q: My agent's first move is to list `/memories` before it does any real work. I didn't ask for that. Bug?**

That is expected with the Claude API memory tool, `memory_20250818`. The API auto-injects a system prompt that establishes the memory protocol: "always view your memory directory before doing anything else". The recorded runs in the Claude Cookbook's context engineering notebook match it. In Session 1, the initial research pass, the action on turn 1 was the memory call `view /memories`, before any search or file read. The Session 2 run that had an empty memory directory opened with the same call, and its searches began on turn 2. Since the tool is client-side, your backend executes that `view` call, so it needs to handle an empty directory as well as one that holds notes.